**Adding an organization's note to the plugin trust warning**

Claude Code displays a trust warning in the `/plugin` details pane. Administrators can attach their own text to the end of it, though they can't alter the original wording this way. Starting with v2.1.339, someone who types `/plugin install` followed by a git address or `name@marketplace` reads that text once the install is done. The text goes in the managed setting `pluginTrustMessage`.